Does a résumé rewritten by Claude earn approval from a panel of recruiters? That is what a careers startup wants to improve, yet convening the panel is expensive, so its developer counts action verbs per bullet and treats that count as the score.

The `/claude-api hillclimb` flow, a loop of running a fixed eval and editing the app, wants the eval to measure the outcome being improved and not a behavior merely assumed to correlate with it. The verb count is a behavioral proxy, a cheaper stand-in for the real result.

A proxy is allowed when the real outcome costs too much to measure every round, on two conditions. It is declared as a proxy up front, and the winning version is run once on the real eval at the end. Here, the final prompt's résumés go to the recruiter panel.